**Do Compliance API transcripts show everything that happened on someone's laptop during a Claude Code or Cowork session?**

They don't. The Compliance API calls these local sessions: sessions that users run on their own machines or in Claude add-ins while signed in with a Claude Enterprise account. A local session is captured only as its requests arrive at the Claude API. Activity on the device that is never sent to the API leaves no trace in the transcript.

Read a local transcript as an account of what Claude was asked to do and what it returned. It is not a record of what took place on the machine, so an on-device action missing from the transcript may still have happened.